Netlify Enterprise offers enterprise support and SLAs (service level agreements), according to its listing on the Claude Marketplace. Three elements are named: dedicated support, uptime guarantees and expert onboarding. The listing directs these at teams that are moving from prototype to production at scale.